After a move to a new hosting provider, a PHP podcast show-notes generator sometimes cannot reach Claude. The log records that a connection problem occurred but not what went wrong underneath, and the operator needs that detail for a support ticket.

In the Anthropic PHP SDK, the reason behind a failed or timed-out connection is reachable from the `Anthropic\Core\Exceptions\APIConnectionException`. Calling its `getPrevious()` method gives back the underlying exception. The result is `null` when no underlying exception exists, so the code must allow for that:

```php
use Anthropic\Core\Exceptions\APIConnectionException;

try {
    $message = $client->messages->create(
        maxTokens: 1024,
        messages: [['role' => 'user', 'content' => $transcript]],
        model: Model::CLAUDE_OPUS_5_6,
    );
} catch (APIConnectionException $e) {
    $cause = $e->getPrevious();
    echo $cause?->getMessage();
}
```